**Where an Amazon Bedrock client gets its region in the `anthropic` Python SDK 1.x**

The `anthropic` Python SDK has two client classes for Amazon Bedrock: `AnthropicBedrock` and its asynchronous counterpart `AsyncAnthropicBedrock`. In version 1.x both require an AWS region. They look for one in three places, in a fixed order:

1. The `aws_region=` argument given to the constructor.
2. The environment variables `AWS_REGION` / `AWS_DEFAULT_REGION`.
3. The region configured for the boto3 session or `aws_profile`. Version 1.x honours the profile when it looks up the region.

An explicit argument therefore takes priority over the environment, and the environment takes priority over the session or profile.

```python
client = AnthropicBedrock(aws_region="eu-west-1")
```

When all three places are empty, the two major versions differ. A 0.x client issued a warning and fell back to `us-east-1`. A 1.x client raises `ValueError` at construction, so the failure appears on the line that builds the client.

A constructor call without `aws_region=` is not wrong for that reason alone. Many deployments supply the region outside the Python code, through an env file, a Dockerfile, a deployment manifest or AWS profile configuration. If one of these demonstrably provides a region, the call needs no edit for 1.x. If none does, the call needs `aws_region=` or the deployment needs `AWS_REGION`.

The value should not be guessed. Writing `"us-east-1"` into the code is correct only when someone confirms that the old implicit default was the region the application really used. Where the repository does not reveal the answer, the call site stays unedited and is reported as needing a region.